Amazon Bedrock, taken as the listing separate from Amazon Bedrock (`bedrock-runtime`), supports per-message effort for the Messages API on just three models: Claude Fable 5.1, Claude Mythos 5.1 and Claude Opus 5.5. The status there is beta. Per-message effort means setting a new effort level for later turns of a conversation with a `role: "system"` message that holds `output_config.effort`.